**Q: cost-optimize results on LegalBench and tau2-bench?**

Those are two of the four public benchmarks on which Anthropic ran /claude-api cost-optimize, Claude Code's cost audit command, with Opus 5.5 as the baseline. On LegalBench it cached part of the prompt, set low effort and processed tasks through the lower cost Batch API. Cost dropped by ~67%, thinking tokens dropped by ~84%, and accuracy moved by less than a point. On tau2-bench retail, cost-optimize found that ~93% of the prompt could be cached. That reduced spend by ~73% with no change in the pass rate.